**Chaser plugin for Claude: eleven tools, all about tasks?**

Yes. The Claude marketplace entry for Chaser, the Slack-native project management and task app, lists 11 tools, and every name begins with the `tasks_` prefix. The full set is `tasks_acknowledge`, `tasks_complete`, `tasks_complete_for`, `tasks_complete_for_all`, `tasks_create`, `tasks_delete`, `tasks_info`, `tasks_list`, `tasks_log_time`, `tasks_reopen` and `tasks_update`. Three of the eleven share the `tasks_complete` stem: the plain `tasks_complete` plus the variants `tasks_complete_for` and `tasks_complete_for_all`. The remaining eight are named for acknowledging, creating, deleting, getting info on, listing, logging time on, reopening and updating tasks.